The Claude Academy connector, which brings Anthropic's free learning site into Claude, presents an item in one of two ways depending on the app. Where the app supports it, the item appears as an interactive card that can be read in place, with its images. Choosing a lesson on a course's card usually opens the lesson right there. Apps without that support receive the item's text and a link.